**List API Keys gave me what looks like a masked string. Which parameter unmasks it so I can call Claude?**

The value can't be unmasked through those endpoints. In the Claude Admin API, List API Keys and Retrieve API Key both return a partly hidden hint of a key's secret and never the secret itself, so neither one is a way to obtain a working credential. To get a Developer API key (the secret you send with each request to Claude), create one on the API keys page in the Claude Console at `platform.claude.com/keys/api-keys`. You pick the expiration as you create it, and it can't be changed afterward. Then keep the key in a secrets manager.